Two shell lines put a machine to work executing tool calls for a self-hosted Claude Managed Agents environment, with no SDK code to write. The first exports the `sk-ant-oat01-...` environment key, and the second names the environment and the working directory.

```sh
export ANTHROPIC_ENVIRONMENT_KEY=sk-ant-oat01-...
ant beta:worker poll --environment-id env_... --workdir /workspace
```

The process started this way executes exactly six built-in tools for the agent: the shell tool `bash` and the file tools `read`, `write`, `edit`, `glob` and `grep`. It is the fixed-toolset worker of the `ant` CLI, `ant beta:worker poll`.